**Practice exercises with answers: a Claude support chatbot in Python**

**Exercise 1.** This fragment comes from a Streamlit app, where `chatbot.process_user_input` sends the customer's message to Claude and returns the reply.

```python
with st.chat_message("assistant"):
    with st.spinner("Eva is thinking..."):
        response_placeholder = st.empty()
        full_response = chatbot.process_user_input(user_msg)
        response_placeholder.markdown(full_response)
```

What would have to change for the customer to see text appear as if typed live?

*Answer.* The fragment renders the reply once, after it is complete. Streaming calls for the Anthropic Streaming API, a front end that is set up to handle incoming chunks of text, and display of each chunk upon arrival.

**Exercise 2.** Is the Streamlit app above the form in which a real-time support chatbot is deployed?

*Answer.* No. Python functions callable within Streamlit suit a test deployment. A real-time Claude support chatbot needs an API service.

**Exercise 3.** Customers now want to check order status. Name a lighter option than adding an architectural layer.

*Answer.* Add tools to the prompt, such as one that retrieves order details. The additions can include prompt chains. Then check whether the required functionality has been achieved.

**Exercise 4.** The bot's tasks have become incredibly varied. Describe a routing design and its drawback.

*Answer.* A separate intent classifier, which sorts the customer's initial query, is worth considering. A decision tree passes queries through the classifier and on to specialized conversations, each equipped with its own tools and system prompt. The drawback is latency, which can rise because the method takes an additional call to Claude.